# How to get ready for the "Claude on Google Cloud" course

The Claude Academy course "Claude on Google Cloud" teaches you to set up and configure Claude models through Google Cloud's Agent Platform. Four prerequisites apply, two of them skills and two of them forms of access. Work through the steps below before you begin.

**Step 1: Check your Python.** The course expects proficiency in Python programming.

**Step 2: Check your JSON.** Basic knowledge of handling JSON data is enough. The bar here is lower than the one for Python.

**Step 3: Confirm your Google Cloud access.** You need a Google Cloud account, and that account must have Agent Platform access.

**Step 4: Obtain a Claude API key as well.** The key is required alongside the Google Cloud account. The reason is one particular project: the one in the course's Model Context Protocol section calls the Claude API directly.

**Step 5: Start with the fundamentals.** Open "Accessing Claude with the API," which is the designated starting point. It covers five topics:

- API authentication
- basic requests
- conversation management
- system prompts
- structured output generation

If you can answer yes to Python proficiency, basic JSON handling, a Google Cloud account with Agent Platform access and a Claude API key, you meet every listed prerequisite for "Claude on Google Cloud."